**A JSON parser rejects boxed `ant` output**

When a program that expects JSON receives a Claude API response framed in a box, the `ant` CLI was run with `--format pretty`. That format is designed for people reading the response, and it does not emit JSON. Switching to `json` or `auto` yields indented JSON:

```bash
ant models retrieve --model-id claude-opus-5-6 --format json
```

The remaining choices are `jsonl`, `yaml`, `raw` and `explore`, all selected through the same global `--format` flag.